Dog walkers on a pet-care marketplace leave terse visit notes, and the company wants them turned into friendly updates for owners. One engineer handles batch jobs in Python, another runs the web server in TypeScript, and each needs a first working call to Claude Opus 5.6.

Anthropic's Python and TypeScript SDKs follow the same steps. Install the package (`pip install anthropic` or `npm install @anthropic-ai/sdk`), construct the client with no arguments, and call `client.messages.create` with a model ID, `max_tokens` and one `user` message. TypeScript awaits the call. In both languages the reply is in `message.content`.

```python
import anthropic

client = anthropic.Anthropic()
message = client.messages.create(
    model="claude-opus-5-6",
    max_tokens=1024,
    messages=[{"role": "user", "content": "Rewrite for the owner: 30 min walk, ate lunch."}],
)
print(message.content)
```

```typescript
import Anthropic from "@anthropic-ai/sdk";

const client = new Anthropic();
const message = await client.messages.create({
  model: "claude-opus-5-6",
  max_tokens: 1024,
  messages: [{ role: "user", content: "Rewrite for the owner: 30 min walk, ate lunch." }]
});
console.log(message.content);
```